Which pages do AI bots reach? One way to find out from within Claude draws on a user's crawler, log files and Google Search Console data. A plugin listing in the Claude marketplace on claude.com describes this check, inviting users to "Check which pages AI bots reach" with those three inputs. That listing belongs to Botify MCP.